**Compose user. How long do I wait, which `.env` gets the new key, and where do I restart? Replacing the sample server API key on self-hosted Claude Managed Agents.**

- **Wait:** after stopping clients and your own workers, allow 1 minute more than `CMA_SANDBOX_MAX_IDLE` as set in the running release's `.env`. By default that comes to 2 minutes, and it lets sandboxes save their memory store files.
- **Which file:** both. Set `CMA_SERVER__API_KEY` in the old `.env` and in the new one.
- **Restart:** run `docker compose up -d` from the running release's Compose directory. After an upgrade, that means the new directory.

Save the logs just before restarting, because the restart erases them.